**Q: We found several small control gaps in the same process. None is significant alone, so I assume we can close each one out separately?**

That assumption is mistaken, according to the audit-support skill in Anthropic's finance plugin, which supports SOX 404 work. It says deficiencies that are not significant individually may be significant in combination, and it gives four steps for this deficiency aggregation. First, identify all deficiencies in the same process or affecting the same assertion. Second, evaluate whether their combined effect could result in a material misstatement. Third, consider whether deficiencies in compensating controls exacerbate other deficiencies. Fourth, document the aggregation analysis and the conclusion. The skill says qualified financial professionals should review its assessments.